**Computing transparency log proofs without the proof endpoints**

You can derive inclusion and consistency proofs for the Access Transparency transparency log (beta) on your own side, because Anthropic's proof endpoints exist only as a convenience. Pick a C2SP tlog-tiles client with ECDSA note key support. If it is generic, wrap it lightly so requests carry `x-api-key` and `anthropic-version` as headers, adding the `organization_id` parameter when the key is a parent-organization key. The client computes the proofs from the log's primary interface, its hash tiles.